Dan, a sales analyst, got an email from IT saying the company is leaving its cloud provider setup for Claude Enterprise. He worries about months of chats and has started pasting them into documents.

He doesn't need to copy them, because Claude Desktop migrates his work at sign-in once IT has turned the migration on:

1. Quit Claude fully, including from the menu bar or system tray, and reopen it.
2. If it opens as before, choose **Log out** from the account menu, then click **Or sign in with Claude.ai** on the welcome screen. Claude restarts.
3. Sign in to the company's Claude Enterprise organization on the same computer, in the same Windows, macOS, or Linux user account as before.

His chats appear as tasks, along with sessions, projects, and scheduled tasks. The original work in the cloud provider app, called Claude (third-party), doesn't change.